The owner of an online plant shop wants a rich view of her sales numbers, but all she has typed so far is "Create an analytics dashboard," and she is hoping the model will guess how much she wants. Anthropic's article "Best practices for prompt engineering for 2026" uses that exact prompt as its example of a vague request. Its advice is to tell the model exactly what you want to see and not to assume it will infer it.

The article's explicit version reads: "Create an analytics dashboard. Include as many relevant features and interactions as possible. Go beyond the basics to create a fully-featured implementation." The two added sentences request comprehensive features and signal that the model should go above and beyond the minimum. If the owner has specific features in mind, the article's advice is to list them as well.